**Sending only new messages to Claude**

Stateless Messages API code resends the entire conversation on every turn. A developer who would rather send just the latest messages can have the Claude API hold the earlier ones briefly on its side. The beta feature that does this is called a message thread. It needs no separate endpoint: requests still go to `POST /v1/messages`, responses are still ordinary messages, and the single new request field is `thread`.